**The memory ID (`mem_...`) on Amazon Bedrock**

A memory's ID, written in the form `mem_...`, is the value passed to retrieve, update, or delete that memory in the beta memory store endpoints of the Claude API on Amazon Bedrock. A memory is a text document at a path inside a memory store, and that path can change. The ID stays the same when it does. In Retrieve a Memory, the ID is supplied as the `memory_id` path parameter.